An admin might want a different model answering across all of Slack, or only in a single workspace or channel. Claude Tag, which is Claude working in a team's Slack channels on Team and Enterprise plans, supports both. For one place, open that workspace's or channel's page and set its own model, which overrides the inherited choice. For the default everywhere, use the control at the top of `claude.ai/admin-settings/claude-tag`. In both locations the setting is labeled **Model**.